# Right and Wrong Audio Settings for a Zoom Virtual Mic

A virtual microphone in the Zoom Video SDK for Windows sends PCM, which is uncompressed sample data. The "Send Raw Audio" example in the Zoom plugin (anthropics/knowledge-work-plugins) specifies how that data should be produced with FFmpeg and names two ways in which the data itself commonly goes wrong.

| Property | Correct setting | Mistake the example lists |
|---|---|---|
| Sample format | `-f s16le`, 16-bit signed little-endian PCM | None listed |
| Sample rate | `-ar 32000`, 32000 Hz, required | Using 44100 Hz |
| Channels | `-ac 1`, mono | None listed |
| Amplitude | Normalized to ±32767 | Values out of range, heard as too loud or too quiet |

The first three rows are the key FFmpeg flags. Of these, the example singles out the sample rate as required, and its advice for the 44100 Hz mistake is always to use 32000 Hz:

```cmd
ffmpeg -ar 32000 ...  # Not 44100!
```

Amplitude differs from the other rows because the example addresses it in C++ code and not with an FFmpeg flag. When listeners find the audio too loud or too quiet, the stated cause is PCM amplitude out of range, and the remedy is to normalize it to the ±32767 range. An amplitude of 16000 is labelled as 50% volume:

```cpp
const double amplitude = 16000;  // 50% volume
```